List Plugin Shares is an endpoint of the beta organization API on the Claude Platform. It applies to a member-owned Plugin, that is, a Plugin owned by a member of the organization, and it returns the shares that the Plugin's owner has given. The request is a GET that names the Plugin by its `plugin_id` in the path:

```
GET /v1/organizations/plugins/{plugin_id}/shares
```

Results are ordered by when each share was granted, with the most recently granted share first.